A container that handles a single task and then exits needs some way to receive that task. In the Claude Agent SDK's ephemeral session pattern, a one-shot entrypoint takes it from an environment variable named `TASK_PROMPT` and calls the SDK with a turn limit. The Python version:

```python
import asyncio
import os

from claude_agent_sdk import ClaudeAgentOptions, query


async def main():
    async for message in query(
        prompt=os.environ["TASK_PROMPT"],
        options=ClaudeAgentOptions(max_turns=20),
    ):
        print(message)


asyncio.run(main())
```

The TypeScript form is `query({ prompt: process.env.TASK_PROMPT!, options: { maxTurns: 20 } })`. Wrap the loop in a try block for a clean exit at the limit.